**Q: Quick curl to list our org's webhook endpoints on the Claude API? And do I need all the headers?**

This command calls the beta endpoint `GET /v1/organizations/webhooks`:

```bash
curl https://api.anthropic.com/v1/organizations/webhooks \
    -H 'anthropic-version: 2026-10-21' \
    -H 'anthropic-beta: webhooks-2026-10-07' \
    -H "Authorization: Bearer $ANTHROPIC_API_KEY"
```

The `anthropic-version` header is optional for this endpoint. The `anthropic-beta: webhooks-2026-10-07` header is required, and dropping it produces a `404`. Your API key goes in the `Authorization` header as a bearer token, read here from the `ANTHROPIC_API_KEY` environment variable. The call also returns `404` until Anthropic has turned organization webhook endpoints on for your organization, and the results exclude endpoints that belong to a workspace.